**Telling an MCP server the protocol version over HTTP**

With the initialization handshake gone, an HTTP server for the Model Context Protocol (MCP) learns the client's specification version from each individual request. A request that omits the version, or names one the server does not support, should be rejected. SEP-2575 ("Make MCP Stateless", created 2025-06-18) requires HTTP clients to supply the value in a mandatory header named `MCP-Protocol-Version`, for example:

```
MCP-Protocol-Version: 2025-06-18
```

This rule reflects the design as accepted in that Final SEP, which does not include later protocol changes, so verify it against the current specification.